**We run Claude Desktop against a third-party provider and push config through managed settings. Am I right that `CLAUDE_CODE_AUTO_MODE_MODEL` is supported there now?**

You are right, with one condition on timing. Claude Code 2.1.323 added support for `CLAUDE_CODE_AUTO_MODE_MODEL` in managed settings for Claude Desktop sessions on third-party providers. The support takes effect once Claude Desktop includes that version of Claude Code.

What matters is therefore the Claude Code version inside Claude Desktop. If you place the variable in managed settings while Claude Desktop does not yet include 2.1.323, this support is not yet in effect for those sessions.